# Design note: caching, thinking and token visibility in a C# chat service

**Context.** Our chat service uses the Anthropic C# SDK and streams replies from Claude. We want prompt caching, thinking and better visibility into token use. This note records which SDK releases supplied each piece.

**Caching.** Version 12.8.0 (2026-02-19) added top-level cache control, also called automatic caching. One of our components goes through Microsoft.Extensions.AI, and for that path 12.17.0 (2026-04-23) added prompt caching via a `WithCacheControl` extension. Cache diagnostics were supported from 12.21.0 (2026-05-13) as a beta.

**Thinking.** Adaptive thinking came with Claude Opus 4.6 in 12.4.0 (2026-02-05). The thinking display setting became generally available in 12.10.0 (2026-03-31). For streaming, 12.23.0 (2026-05-21) added the `thinking-token-count` beta, which puts estimated tokens in thinking block deltas. Those numbers are estimates, and our dashboard will label them that way.

**Usage detail.** Version 12.24.0 (2026-05-28) added `usage.output_tokens_details`, along with mid-conversation system blocks and support for `claude-opus-4-8`.

**Models considered.**

| Model or mode | Added in |
|---|---|
| Fast mode for `claude-opus-4-6` | 12.5.0 (2026-02-12) |
| `claude-sonnet-4-6` | 12.6.0 (2026-02-17) |
| `claude-mythos-preview` | 12.12.0 (2026-04-07) |
| `claude-opus-4-8` | 12.24.0 (2026-05-28) |

**Decision.** We set 12.24.0 as the minimum SDK version, because it is the newest release among those listed and `usage.output_tokens_details` is required for the dashboard. Cache diagnostics and `thinking-token-count` were both introduced as betas, so each sits behind its own configuration switch in our service.